Template resolution in the canva-creator skill (Anthropic's small-business plugin) happens once per session, and the same Canva template is used across calendar rows unless the calendar mixes asset types. The call depends on the owner's Canva tier. Enterprise uses the brand templates endpoint, filtered by asset type, while Pro/Teams uses a design search by template name:

```
GET /v1/brand-templates
GET /v1/designs?ownership=any&query={template name}
```

On Pro/Teams, Claude surfaces the top 3 results to the owner and confirms one before generating anything.